A furniture retailer uses a customer support tool built on Claude. The tool's vendor asks the retailer to apply to Anthropic and sends a link, and the developer who manages the tool wants the exact clicks.

The link opens the Verification Portal, Anthropic's site for applying to programs such as Enterprise Frontier Safeguards (EFS, in beta). Applying requires the Organization Admin role and a work email on the company's domain. The steps are:

1. Open the link and sign in to the company's organization. With no organization yet, create one and select **Company or organization**.
2. Click **Link profile**, which links the organization to the applicant's user profile at the vendor.
3. Among the offered programs, open **Enterprise Frontier Safeguards** and start the application.
4. Follow the prompts, and choose **From a platform's link** if the form asks how the company is applying.

The portal calls the vendor a platform or partner.